**Q: Does Claude always have to be off before the Claude Tag API will remove a Slack channel? I assumed that check protected every organization.**

It doesn't cover all of them. The Claude Tag API (beta, available to Claude Enterprise organizations only) usually refuses a removal while Claude is on, answering `400` with `slack_channel_enabled`. An organization with a restricted compliance configuration, such as zero data retention, can't turn Claude off through the API. Its removal request removes the channel even while Claude is on.

Such an organization is still subject to two blocks that apply to everyone. A group direct message can't be removed through the API, and neither can a channel with certain settings that an organization owner manages in claude.ai. Both return `400` with no `error_code`.